A meal-kit service has Claude build each customer's weekly shopping order by calling an order function with many ingredients. Occasionally the arguments are unusable because the output ran out of room partway through the call. On the Claude API, this is a `max_tokens` stop whose final content block is an incomplete `tool_use` block, the block that holds a tool call. The fix is to resend the same request with a larger limit to get the full call. In Python, with `client`, `messages` and `tools` from the first request:

```python
if response.stop_reason == "max_tokens" and response.content[-1].type == "tool_use":
    response = client.messages.create(
        model="claude-opus-5-6",
        max_tokens=4096,
        messages=messages,
        tools=tools,
    )
```

This check suits requests without strict tools. With strict tools, retry after every `max_tokens` stop, since the cut-off call can be absent. Requests with Resumable Messages (beta) enabled follow that feature's steps.